**Seeing the query Claude searched with**

Claude's built-in web search tool runs searches automatically, but the wording of the search is still visible to the developer. Someone who wants to check what Claude looked for, such as the phrase it used to find research on building leg muscle strength, can get the exact query from the Claude API response. Among the blocks returned there, the one that holds it is the `ServerToolUseBlock`.